When setup hours are missing for a work order, skills in the claude-for-manufacturing plugin regard the division between setup time and run time as unknown and do not re-amortize it as though it were known. The consolidated dataset contract ties this to a null in `actual_setup_hours`. A second limit concerns ranking: certain operation actuals remain in the workbook and remain visible, yet they can never be placed above an estimate derived from geometry. Those are the `operation_actuals` rows whose `actuals_confidence` is `probable_standard`.